**Switching models mid-prompt**

A user partway through typing a prompt in Claude Code can change models at that moment, an ability that arrived with release 2.0.65. Which keys to press depends on the operating system. On macOS the shortcut is option+p, while Linux and Windows users press alt+p.